A veteran in-house litigator at a railway operator has worked with the same law firm partners for years, and her emails to them run a single sentence. She fears an automated draft will arrive as a numbered questionnaire that sounds nothing like her.

The `/oc-status` skill in the litigation-legal plugin of Anthropic's claude-for-legal repository does not enforce a minimum template. Its body skeleton for status emails to outside counsel has numbered items for status, upcoming deadlines, pending decisions and budget, but house tone comes first. If that tone is "one line, first name, done," the draft honors it and skips the bulleted structure.

The skill tells Claude to match the plugin's configuration file, which holds the outside counsel directive style:

`~/.claude/plugins/config/claude-for-legal/litigation-legal/CLAUDE.md`

The skill notes that some shops are "dear counsel" formal and others are first-name-and-bullets, and it says to match whichever applies.